**Q: Ruby SDK + Bedrock Messages API. Shortest working snippet?**

For Claude in Amazon Bedrock (the `bedrock-mantle` endpoint), run `bundle add anthropic` and `bundle add aws-sdk-core`, then `require "anthropic"` and construct `Anthropic::BedrockMantleClient` with an `aws_region`. Requests go through `client.messages.create`, which takes `model`, `max_tokens` and `messages`:

```ruby
require "anthropic"

client = Anthropic::BedrockMantleClient.new(aws_region: "us-east-1")

message = client.messages.create(
  model: "anthropic.claude-opus-5-5",
  max_tokens: 1024,
  messages: [{role: "user", content: "Hello, Claude"}]
)

text_block = message.content.grep(Anthropic::Models::TextBlock).first
puts text_block.text if text_block
```

The last two lines pick the first text block out of the response content and print it. The model ID `anthropic.claude-opus-5-5` is Claude Opus 5.5, which needs model access enabled in your AWS account. Its criteria are shown in the AWS console.